**Single-issuer rule for protected MCP servers**

The issuer is the authorization server that issued a token, and a protected Model Context Protocol (MCP) server should accept only one. Tokens from other issuers or from other tenants should be rejected. The rule has one exception, which is a server that is meant to be multi-tenant. Accepting extra issuers is a common mistake in MCP servers secured with OAuth.